Automatic conversation compaction was added to Claude Code, Anthropic's agentic coding tool for the terminal, in version 0.2.47. Its stated purpose was infinite conversation length. The feature could be toggled with the /config command. That release also brought Tab auto-completion for file and folder names and Shift + Tab for toggling auto-accept on file edits.